**Q: Non-interactive Claude Code run with `-p`, auto mode, nobody watching. What happens at the block limit?**

Auto mode's classifier model reviews each action it's given, and ordinarily 3 blocks in a row or 20 blocks total pause auto mode and bring back prompts. If your `-p` run has no permission host, Claude keeps working past the threshold instead.

From then on, a blocked action from the main conversation runs only if a `PermissionRequest` hook allows it. Without such a hook, the action stays blocked while Claude carries on.

One setting puts an end point on this. With `permissions.denyInsteadOfPrompting` on, the turn ends after 20 consecutive blocked or refused calls.